The Anthropic SDK's OpenTelemetry support, known as SDK tracing, carries no model restriction: every Claude model works with it. The SDK emits a span for each request that it sends and for each tool use that its tool runner runs, and your application's OpenTelemetry exporter delivers those spans to your observability platform. Calls to `claude-opus-5-6`, `claude-fable-5-2`, `claude-sonnet-4-6` and `claude-haiku-4-5-20251001` can all be traced this way. The feature's status is stable.